POST is the HTTP verb for modifying a Claude Tag bundle's plugins, repositories, credentials or domains, and the request goes to the URL that a GET would use to read the same thing. The example shows the pairing for domains. In the Anthropic Go SDK the rule holds for each beta `Update` method found on `Plugins`, `Repositories`, `Credentials` and `Domains` beneath `client.Beta.Organization.ClaudeTag.Bundles`.

```go
// GET  /v1/organizations/claude_tag/bundles/{bundle_id}/domains/{domain_id}
client.Beta.Organization.ClaudeTag.Bundles.Domains.Get(ctx, domainID, getParams)

// POST /v1/organizations/claude_tag/bundles/{bundle_id}/domains/{domain_id}
client.Beta.Organization.ClaudeTag.Bundles.Domains.Update(ctx, domainID, updateParams)
```